**Will staff lose their connected tools overnight?**

Noor runs IT for an advertising agency whose staff use Claude with connectors, the integrations the organization has added for its other tools. She wants per-team control over them but expects a flood of tickets from people who suddenly lose access.

Connector permissions in Claude Enterprise custom roles start without disruption. When they're enabled, each existing custom role is seeded with the "All connectors" grant at "Always allow," so members' access doesn't change. Noor narrows access from there, role by role.

Roles created afterward start from a different default: a new role is set to "Needs approval" on every connector. The create-role flow steps through the Connectors tab, so she sees that setting before saving. If a new role should match the older ones, she changes the level there.